**Q: I keep seeing people mention "New Look" for Claude Code in VS Code. What is it, and when did it show up?**

New Look is a redesign of two parts of the Claude Code extension for VS Code: the chat panel and the sessions list. Anthropic's changelog announced it on December 7, 2026, in an entry titled "New Look is now available in Claude Code for VS Code." The entry described it as something you can switch the extension to, controlled by a VS Code setting named New Look (`claudeCode.newLook`). According to Anthropic, it needs version 2.1.333 or later of the extension, and it is on by default for anyone whose first install in desktop VS Code was version 2.1.339 or later.